**Q: Our financial year ends 30 June. If I ask Anthropic's Small Business plugin for Q1, it should give me July to September rather than January to March. Have I got that right?**

You have. The plugin's currency and locale rule resolves "this quarter," "year to date," "FYTD" and "last financial year" against the stored `Financial year end` field, not the calendar year. It gives your case directly: for a business with a 30 June year end, "Q1" means July to September. The exception is when you, the owner, say you mean calendar periods. Skills are also told to resolve the financial-year dates once per run and reuse them throughout that run.